Picture a chat application on the Claude API whose user flips a toggle for shorter answers after many exchanges. Editing the top-level `system` prompt would alter bytes in the cached prefix, and prompt caching invalidates everything after a change. The better move leaves `system` alone and adds the new rule to the end of the message list, where it still speaks with the operator's authority. That added entry, `{"role": "system", "content": "Terse mode enabled - keep responses under 40 words."}`, is a mid-conversation system message, usable only on models that support the feature.